"It went up, so I'm keeping it," says a developer after reordering the instructions of a Claude-powered garden-pest advisor. Her teammate asks what the advisor now does differently, and she has no answer.

In eval hill-climbing, where an app is edited and re-scored in rounds, every score delta should be tied to a mechanism. Two kinds of evidence count. One is a shift in how often the mechanism engaged, for example the advisor consulting its pest lookup tool in more cases than before. The other is specific flips in the traces: named cases that went from fail to pass, with the changed behavior visible in the transcript.

If she can point to neither, the gain is as likely to be noise or a measurement artifact as a real improvement. She treats it with distrust and goes back to the traces to look for the behavior behind it.